`generate_tool_call_response()` and `run_tools_eagerly` are two features of the Python tool runner, the beta Claude SDK helper that automates tool loops, and TypeScript names them `generateToolResponse()` and `runToolsEagerly`. Both can execute tool calls from a turn that stops with `schema_enforcement_failed`, the reason models later than Claude 5.5 can give when output doesn't match your schema. The method runs those calls when invoked, so call it only when the stop reason is `tool_use`. The eager setting can run a complete call before the turn stops, so keep it off for tools with side effects.

```python
for message in runner:
    if message.stop_reason != "tool_use":
        continue
    tool_response = runner.generate_tool_call_response()
```